# Decision guide: choosing a block on the Word path

In the `k12-lesson-differentiation` skill from anthropics/k12-teacher-skills, Claude describes a teacher plan and three tier worksheets as blocks in `differentiation.json`. On the Word path a renderer reads those blocks one by one, and the questions below decide which block to write. They apply to the Word path only.

**Is it running prose?** Use `paragraph` or `labeled`, and stop at 3 sentences.

**Is it an aside?** Once it runs past one sentence, move it into a `callout` block of its own.

**Is it the standard?** Quote it a single time, in the target-standard callout drawn from the `shared` block.

**Does it say parallel things about each tier?** Put all of it in one `table`. Rows are phases or features, columns are tiers, and each cell holds about 25 words or fewer.

**Is it a title?** Section titles are `h2` or `h3` heading blocks, never bold paragraphs. The short, student-friendly subheading of a scaffold prompt is an `h3` on a line by itself.

**Does it have rows and columns?** Data tables, "complete the table" tasks and row-and-column organizers must take this shape:

```
{"type": "table", "headers": [...], "rows": [[...]]}
```

A row of empty strings comes out as ruled writing space. Drawing the table inside a `text` field does not work, because markdown pipe rows, box-drawing characters, ASCII art and symbol glyphs such as ■ and □ print literally on the page and fail print-safety.

**Is it a set of points?** Use a `list` block. Bullet characters (•, -) typed into a `text` string are ruled out, since a paragraph collapses line breaks and the points merge into one line.